**Troubleshooting Claude Tag: network behavior that doesn't match the domain list**

Domain entries (hostnames allowed with no credential), connectors (credentials for a service) and the channel environment's network access setting control what Claude Tag's sandbox can reach from a Slack channel. Some traffic follows other rules, which explains the following symptoms.

**A domain entry exists, yet Claude can't open a page on that host.** In an Anthropic-hosted environment, pages that Claude opens with its built-in fetch tool follow the environment's network access setting. Domain entries and connectors affect only requests that go through Agent Proxy, the component at the network boundary. Give the channel an environment that allows the host.

**Claude can't reach a GitHub repository, and allowing hosts changes nothing.** In an Anthropic-hosted environment, GitHub API requests and git operations travel through a separate GitHub proxy that none of the three settings governs. The proxy limits them to repositories granted to the channel, so grant the repository.

**Claude cloned a repository that nobody granted.** The GitHub proxy has one exception: git may still be able to clone public repositories that weren't granted to the channel.

**Web search works although few hosts are allowed.** This is expected. Searching runs on Anthropic's servers, not in the sandbox, so domain entries, connectors and the environment setting have no say over it.

**An API call to an unlisted host fails.** In an Anthropic-hosted environment, a host stays unreachable when no domain entry, connector or environment setting allows it. Behind a self-hosted Agent Proxy, the request is refused when no domain entry or connector allows the host, with a few exceptions such as the Anthropic hosts allowed by default.